Which immunizations a person has had, what allergies are on file, who is on their care team and which medications and prescriptions they have are all questions of clinical history. So are their conditions, procedures, visits and care plans. A Claude user can ask about each of these items in their own record by adding the Flexpa connector from the Claude marketplace.